**Q: How fast can the public sign in once I lift the organization-only limit on our Claude OAuth app?**

That hinges on approval. In the signing in with Claude beta, opening an app that Anthropic has approved lets anyone sign in after a few minutes.

For an app that Anthropic hasn't approved, only test users can sign in until it does. The change also takes access away: members of your Claude Console organization who aren't test users lose sign-in when you open the app. To protect key people, add them as test users in the same save that opens the app. You can keep up to 10 this way.